The tool search tool in the Claude API, which lets Claude look through a tool catalog and load what it needs, limits the length of each search input. A regex pattern can be at most 200 characters long. A BM25 query can be at most 500 characters long. A pattern over the 200-character limit produces the `invalid_tool_input` error code in the body of a 200 response.